**How does Airtree prep for board meetings with Claude Cowork?**

The venture capital firm Airtree created a board meeting preparation Skill, an automation of a routine task that runs in Claude Cowork. As Partner Jackie Vullinghs described it to Anthropic, the Skill gathers from four places. It reads all the board materials in a portfolio company's Google Drive folder, searches Slack for references to the company and updates, browses the web for recent competitor news and market developments, and looks at the public market comparables in the company's competitor set. It then cross-references that information against the previous board preparation to track what has changed, what commitments were made, and what is still outstanding.